**Giving a self-hosted Claude Managed Agents session persistent memory**

Teams that run Claude Managed Agents sessions in a self-hosted sandbox, using a Go, TypeScript, or Python SDK worker, do not have to copy memory contents in and out by hand. The worker fetches each attached store into the sandbox at that store's `mount_path` and returns the agent's edits to it. This support arrived on August 19, 2026, when self-hosted sandbox sessions became able to attach memory stores.